An engineer testing the call that links a payment to an invoice sends the type in capital letters and gets back `Invalid entity_type`. The tres-invoice-bill-matching skill in the TRES Finance plugin for Claude Code documents the cause: the TRES `matchApAr` mutation takes `entityType` in lowercase, either `"invoice"` or `"bill"`, and rejects uppercase values.

```graphql
mutation Match($entityType: String!, $matches: [SubTxMatchInput]!) {
  matchApAr(entityType: $entityType, matches: $matches) {
    results { subTxId entityId depositAccountId }
  }
}
```

The `matches` variable is a list of `SubTxMatchInput`. In each entry, `subTxId` identifies the sub-transaction and is a string, such as `"4548595830"`. The `depositAccountId` is an integer, the id of the ERP integration account. The `entityId` is also an integer, the database id of the invoice or bill. The mutation returns `subTxId`, `entityId` and `depositAccountId` under `results`.